**Do I need to open an inbound port so Anthropic can push jobs to my self-hosted Managed Agents worker?**

Not if you choose the always-on pattern. In Claude Managed Agents (beta), an always-on self-hosted worker is a long-running process that keeps polling the work queue. The worker asks for work itself, and all of its traffic consists of outbound HTTPS requests. Anthropic never has to reach your host, so you have no endpoint to expose.

The requirement you have in mind belongs to the other pattern, webhook-triggered workers, which do need an endpoint that Anthropic can reach. With always-on, you instead keep a process running and polling continuously.